**Q: We aren't on GitLab Premium. Does that rule out giving Claude Tag its own account?**

No. On GitLab Premium or Ultimate, a GitLab service account is the cleanest fit for Claude Tag because it is clearly non-human. On other tiers, a regular user works the same way, and you treat it as a bot seat. In both cases, create an account that exists only for Claude, such as `claude@yourcompany.example.com`. Give some thought to its display name and avatar as well, because those are what your teammates see on Claude's comments and issue activity in GitLab.